SEP-1302, a Model Context Protocol (MCP) proposal created on 2025-08-05, listed five examples of Interest Groups, the community groups that discuss and collect problems. Each came with the Discord channel it used at that time. Security in MCP was in #security and auth in MCP was in #auth. Using MCP in an internal enterprise setting was in #enterprise-wg. Tooling and practices for hosting MCP servers were in #hosting-wg, and those for implementing MCP clients were in #client-implementors.